Clickable text is possible in the script-driven bar at the bottom of Claude Code, provided the terminal supports hyperlinks. WezTerm, Kitty and iTerm2 are examples of terminals that do. On Windows/Linux you hold Ctrl while clicking the link, and on macOS you hold Cmd. A status line script creates such links by printing OSC 8 escape sequences in its output.